Why would a Claude API agent with prompt caching pay for cache writes again in the middle of a session? One cause is the removal of old tool results: clearing content invalidates cached prompt prefixes, and a write cost follows each time, though later requests can reuse the new prefix. The remedy is to clear enough tokens per event to make that worthwhile. A guaranteed minimum is set with `clear_at_least` on the tool result clearing strategy, `clear_tool_uses_20250919`, in the context editing beta (header `context-management-2025-06-27`).